While reviewing a new laptop image, a systems engineer assumes that saved Claude chats are already scrambled on disk, because he read that connector sign-ins are protected by macOS Keychain and Windows DPAPI. That assumption is wrong for Claude Desktop on Claude for Government. The operating system encryption that protects those connector credentials does not apply to conversation content, and the application does not encrypt its locally stored conversation files itself.

Encryption at rest therefore depends on full-disk encryption on the workstation, such as BitLocker, FileVault, or LUKS, so that is what the engineer should confirm in the image. Crashes matter too. A crash can leave an unencrypted crash dump in the application data directory (for example, `%LOCALAPPDATA%\Claude-3p` on Windows), and that dump can hold conversation text or a credential.